When many NDAs arrive, each one should be screened against identical reference material, with the playbook and the standard mutual template loaded a single time. Claude Cowork supports this through shared project knowledge that applies to every inbound agreement. To get it, take the working folder that holds those two documents, added in the Claude desktop app, and save that folder as a project.